Predictable failures allow a developer to improve results systematically by tuning the prompt. That reasoning is what the phrase "deterministically bad in an undeterministic world" stands for. The help command of Claude Code's Ralph Loop plugin reports this phrase as a description of the Ralph Wiggum technique, the method of feeding Claude the same prompt in a continuous loop that the plugin implements.